An application that runs Claude on Microsoft Foundry and needs answers attributed to its own knowledge base can get them with any model. The same is true for deployments on Amazon Bedrock, on Amazon Bedrock (bedrock-runtime) and on the Google managed version of Claude Models on Google Cloud. In all four cases the content travels in `search_result` blocks, sent in a user message or a tool result. No other API is named for the feature on these platforms besides the Messages API.